**`engines["claude-code"]` in `plugin.json`**

`engines["claude-code"]` is a field that Claude Code 2.1.323 added to a plugin's `plugin.json` file. It states the range of Claude Code versions that the plugin is meant for. When the running Claude Code version falls outside that range, the plugin is not installed, not updated and not loaded. The field also guides selection: install and update pick the newest version of the plugin that fits.